An apprentice electrician, Noor, studies load calculations with Claude and has been adding "reason it out first" to each question. For quick definitions she wants the opposite. A switch would be easier than rewriting every prompt.

The thinking toggle in the Claude app controls whether Claude works through its reasoning in an expandable section before responding. Where she finds it depends on the model. For models with effort levels, Noor clicks the model name next to the send button, mouses over "Effort" and switches the "Thinking" (or "Extended") toggle on or off. For other models, she clicks the model name and switches the "Extended" toggle directly. If she sees no toggle under "Effort," she may be on a model where thinking is always on, such as Claude Opus 5.5, and a lower effort level makes it think less.